**A false "background task completed" notice at the start of a sweep**

A "background task completed" notification that arrives the moment a tau2-bench sweep begins may be indistinguishable from a genuine finish, even though the work has only just started. The cause is a shell that forks and exits with code 0 right away because the command ended in `&`. For this reason the eval-audit-and-sweep skill, from Anthropic's "Picking the Right Model" workshop, says not to start the runner from a shell-out tool like this:

```bash
nohup python sweep_runner.py > out &
```